A tabletop role-playing app gives every campaign its own set of persistent notes for the game-master agent. The developer tracks them in a spreadsheet and now needs to find all sets made last spring, retired ones included.

Each set is a Claude Managed Agents memory store (public beta), a workspace-scoped collection of small text documents, and the API can answer the question itself. The `list` operation, found under `client.beta.memory_stores` in Python, accepts `created_at_gte` and `created_at_lte` to bound the creation date and `include_archived` to cover archived stores.

Four more operations handle routine management: `retrieve` fetches one store, `update` changes it, `delete` removes it and `archive` retires it. Archiving needs care because there is no unarchive. An archived store can't be updated or attached to new sessions, and its memories can't be created or updated.